The developer of a beekeeping manual generator logs a response from the Claude API that stopped early and finds two lists of output. She wonders which one belongs in the follow-up request.

She has enabled Resumable Messages (beta, header `resumption-2026-10-08`), which lets one assistant turn pause and continue in a later request. A paused response sorts its output by whether it is finished:

```json
{
  "content": [{ "type": "thinking", "thinking": "", "signature": "EqQBCgIYAhIM..." }],
  "incomplete_content": [{ "type": "incomplete_text", "text": "An ind", "citations": null }]
}
```

Only `content` goes back. It holds the complete blocks, which she adds to an `assistant` message at the end of `messages`. The items in `incomplete_content`, such as the `incomplete_text` fragment above, are for information only and must stay out of `messages`. The resumption token stands for the unfinished block, and the API replays that block itself.